**Keychain and DPAPI in Claude Desktop on 3P**

Keychain on macOS and DPAPI on Windows are the operating systems' secure storage, and Claude Desktop on 3P uses them to encrypt a user's Google refresh token. The app saves this token, which it can exchange at Google for access tokens, once the Google consent flow ends successfully, and the **Sign in with Google Cloud** page closes. This is the final step of in-app Google sign-in for Google Cloud's Agent Platform (formerly Vertex AI).